An RBAC (role-based access control) Group is either created directly, for example in the organization's admin settings, or provisioned by the identity provider. The first origin is reported as `"direct"` and the second as `"scim"`, and these are the two available values. Terraform users find this origin in `source_type`, a read-only String on the `anthropic_beta_rbac_group` data source of the public beta Anthropic Terraform provider.